Priya runs platform engineering at a logistics company, and her team has just retired two services and started a new one. She wants a script to set which GitHub repositories Claude may change and which it may only read, all in one call.

The Claude API's Update Bundle Repositories endpoint, part of the beta Claude Tag API, does this. A Claude Tag Bundle grants Claude write access or read-only access to GitHub repositories, and this endpoint replaces the repositories on those lists:

```
POST /v1/organizations/claude_tag/bundles/{bundle_id}/repositories
```

The `bundle_id` path parameter is the Bundle's identifier, and it starts with `capp_`, as in `capp_011CZkZjLP1cWxj5EtMmdgbq`. Because the call replaces a list instead of appending to it, Priya's script sends every repository that the list should hold afterwards. Some Bundles are managed in claude.ai, and updating one of those returns 400.